For putting images or video on LinkedIn drafts from inside a Claude chat, five tools carry "media" in their names. Two of them also mention a URL: `attach_media_from_url` and `create_media_upload_url`. The other three are `upload_media`, `list_media` and `pick_media`. All five belong to the Taplio plugin on the Claude marketplace, where they appear alongside tools for drafts, posts and analytics.